A developer building a warehouse-inventory assistant on Claude Platform on AWS wants to fetch her organization's activity history from a script, including any time Anthropic staff viewed its data. She has AWS credentials but doesn't know where to send the call.

What she wants is the Compliance API Activity Feed, which carries Access Transparency's `anthropic_access` events. It is read with a `GET` request over HTTPS:

```
GET https://aws-external-anthropic.{region}.api.aws/v1/compliance/activities
anthropic-version: 2023-06-01
```

The host is `aws-external-anthropic.{region}.api.aws`, and she replaces `{region}` with the region of one of her workspaces. The path is `/v1/compliance/activities`, and the `anthropic-version` header is set to `2023-06-01`.

The lines above leave out the signature. Each request must be signed with AWS credentials, and the IAM principal needs the `aws-external-anthropic:ListComplianceActivities` action.